A student who signed up for Claude earlier with a university email may want old conversation data available in the account that the university now sponsors. Direct migration from one account to the other is not possible. Instead, the student can run a data export from the older account and upload the JSON conversation data to the Claude for Education account. At login, the student picks which of the two accounts to use.